**Q: How much of my Python agent do I have to rewrite to get automatic history summarization?**

Almost none of it. If you use the Anthropic Python SDK tool runner, `client.beta.messages.tool_runner`, you add the `compaction_control` parameter and leave the rest of the workflow unchanged. The Claude Cookbook tutorial of November 24, 2025 ran the exact same ticket workflow with only that parameter added to the runner call. It requires Python 3.11 or higher and Anthropic SDK 0.74.1 or later.

Check your model first. For Opus 4.6, server-side compaction is recommended instead, since it manages context automatically with no SDK-level configuration. SDK-based compaction is useful when you run an older model or want a different, cheaper model to write the summaries.